Doppel, a platform that stops phishing and other social engineering, can request takedowns of attacker infrastructure where it is authorized to do so. How much of that filing is automated depends on the channel. According to Anthropic's Doppel case study, nearly all paid-ad takedown requests are filed automatically, while a little over half of domain and social media requests are.